**Q: Headless Linux box. `xdg-open` with a Claude Code link runs, but no window appears. Why?**

The missing desktop environment is the likely reason. `xdg-open` is the Linux command that passes a URL to its registered handler, and you are probably running something like this:

```bash
xdg-open "claude-cli://open?repo=acme/payments&q=review%20open%20PRs"
```

When it succeeds, a new terminal window opens with Claude Code running and the prompt pre-filled. On Linux without a desktop environment, `xdg-open` may have nothing to dispatch the `claude-cli://` deep link to, so the command can run while nothing opens.

It is also worth ruling out an unregistered handler. Start an interactive `claude` session on that machine, send any prompt, exit, and retry the command.